**Memory tool handlers in multi-user systems**

Memory tool handlers are the application code that carries out the commands of the Claude API memory tool, the client-side tool through which Claude keeps files between sessions. When a system has more than one user, these handlers need two additions: a memory directory for each user, and authentication. The reason is that the reference implementations ship without built-in access control, which leaves that protection to the developer's code.